# Checklist: version and status conditions on Claude Code features

A Claude Code feature can be available on your provider and still depend on a minimum version, a status label, or a session state. Check these before relying on one.

- [ ] **Advisor has an end date.** It is deprecated and turns off starting in January 2027. It works on a Claude subscription and the Anthropic Console. Claude Platform on AWS and Google Cloud (Anthropic managed) need Claude Code v2.1.300 or later. Amazon Bedrock, Google Cloud (Google managed), and Microsoft Foundry don't have it.
- [ ] **Code Mode is experimental.** Every provider offers it, and requirements apply on each.
- [ ] **Auto mode depends on model and version on three providers.** It is available everywhere, but Amazon Bedrock, Google Cloud (Google managed), and Microsoft Foundry require v2.1.293 or later for Haiku 5.5 and v2.1.328 or later for Opus 4.6 or Sonnet 4.6.
- [ ] **Cross-session messaging needs v2.1.224 or later** on macOS and Linux, which includes Linux inside WSL 2. That figure is not the one for native Windows. All providers support the feature, and only a Claude subscription is free of the same-machine limit.
- [ ] **`/list-agents` follows the session.** The command and its alias `/peers` are available only where cross-session messaging is enabled.
- [ ] **`/voice` follows the account.** It requires a claude.ai account, and upgrading Claude Code does not replace that.

As an example, a Linux developer on Bedrock with v2.1.300 meets the version requirement for same-machine messaging and for auto mode with Haiku 5.5. Auto mode with Sonnet 4.6 needs an upgrade, and Advisor is unavailable on Bedrock.